The `matter.md` template in the matter-workspace skill of the regulatory-legal plugin (anthropics/claude-for-legal) begins with a work-product header. That header differs by the user's role and follows the plugin config's `## Outputs` and the `## Who's using this` section of the practice-level CLAUDE.md. After a title line come four fields: slug, opened date, status (active) and confidentiality level, which is standard, heightened or clean-team.

```markdown
# Matter: [Client] — [short description]

**Slug:** [slug]
**Opened:** [YYYY-MM-DD]
**Status:** active
**Confidentiality:** [standard / heightened / clean-team]
```